# The `/merger-model` Command in Anthropic's Investment Banking Plugin

Anthropic's GitHub repository anthropics/financial-services contains an Investment Banking plugin, a set of productivity tools for equity research, valuation, presentations and deal materials. One of its commands, `/merger-model`, builds an accretion/dilution merger model for mergers and acquisitions (M&A) analysis. In finance, a deal is called accretive when it raises the buyer's earnings per share and dilutive when it lowers them.

The command is defined in a short Markdown file at `plugins/vertical-plugins/investment-banking/commands/merger-model.md`. The file opens with a block of metadata between two lines of dashes:

```markdown
---
description: Build an accretion/dilution merger model
argument-hint: "[acquirer] acquiring [target]"
---
```

The `description` field states the purpose of the command in one line. The `argument-hint` field shows the shape of the input: the user names the acquirer, which is the buying company, then writes the word "acquiring", then names the target, which is the company being bought.

Below the metadata comes the main instruction to Claude:

```markdown
Load the `merger-model` skill and build a merger consequences analysis.
```

The command and the skill share the name `merger-model`, but they are two things. The command is what the user types. The skill is what the command directs Claude to load, and the product that Claude is asked for is a merger consequences analysis. The command file itself contains no formulas or modelling steps; it names the skill and the deliverable.